**Question:** I want to find peaks that are more open in one group of cells than in another. I've assumed the same PeakVI method works for clusters and for treated versus control samples. Does it?

**Answer:** It does. PeakVI, the scvi-tools model for single-cell ATAC-seq, tests differential accessibility with `model.differential_accessibility`, where `groupby` names the grouping and `group1` and `group2` name the two groups to compare. The PeakVI reference in the scvi-tools skill of Anthropic's Bio-Research plugin shows both uses on a trained model. The first call compares Leiden clusters '0' and '1', and the second compares the conditions 'treated' and 'control'.

```python
da_results = model.differential_accessibility(
    groupby='leiden',
    group1='0',
    group2='1'
)

da_condition = model.differential_accessibility(
    groupby='condition',
    group1='treated',
    group2='control'
)
```